Halfway through printing a reply, a warehouse's forklift-training kiosk crashes with a null error. It happens in the loop meant to list the manual passages behind each piece of the answer, and only on pieces that have no passage behind them.

In the Claude API C# SDK, `TextBlock.Citations` is null when a block cites nothing, so iterating it directly fails on such blocks. Writing `text.Citations ?? []` substitutes an empty collection. The full loop walks `response.Content`, uses `TryPickText` to pass over anything that isn't text, prints the wording, and then handles that block's citations:

```csharp
foreach (var block in response.Content)
{
    if (!block.TryPickText(out var text)) continue;
    Console.WriteLine(text.Text);

    foreach (var citation in text.Citations ?? [])
    {
        switch (citation.Value)
        {
            case CitationCharLocation c:
                Console.WriteLine($"  from: {c.CitedText}");
                break;
        }
    }
}
```

This assumes the manual was sent as a plain text `DocumentBlockParam` with `Citations = new CitationsConfigParam { Enabled = true }`.